A logistics company runs an internal agent that works for hours reconciling shipment records and patching the scripts that import them. Its prompts were written and tuned for Claude Opus 4.8, and the lead developer has set aside two weeks to rewrite them all before trying a newer model.

A full rewrite is probably unnecessary as a first step. Claude Opus 5 performs well out of the box on existing Claude Opus 4.8 prompts. It is built for complex agentic coding and enterprise work and is particularly strong at long-horizon agentic tasks, meaning jobs where the model acts over many steps toward a goal. The reconciliation agent fits that description. The developer can run the current prompts on Claude Opus 5 first, then tune the behaviors that most often need it, such as response length and progress narration.